`_meta.ui.domain` validation is a check that Claude performs on an MCP App whose resource sets that field, which lets conversations share one sandbox origin. Claude compares the value against the connector URL, from which the expected value is derived by hashing. If validation fails on the web or in Claude Desktop, Claude shows an error instead of rendering the app.